**Decision guide: does Inkbox fit the job?**

Inkbox appears in the Claude marketplace as a plugin with the tagline "Email, SMS, iMessage, and WhatsApp for AI agents." The questions below test a planned use against what its listing says the connector does and does not do.

**Does the job require live phone calls?** Inkbox does not cover this. Voice is outside the connector, which cannot place, answer or end calls and produces no audio or synthetic speech. If the need is only to look back at calls that have already happened, the assistant can review their history and text transcripts, because calls are read-only.

**Must the assistant react on its own when a message arrives?** The listing says that the assistant acts only when the user asks it to. Inkbox does not watch the inbox in the background, does not wake the model, and sends nothing on its own. A plan that depends on Inkbox triggering the assistant unprompted does not match that design.

**Does the job involve WhatsApp?** The answer depends on the Inkbox identity, meaning the set of contact channels that belongs to the assistant. When WhatsApp is enabled for the user's identity, the assistant can read WhatsApp conversations and reply to messages.

**Do two assistants need to exchange messages?** If both are on Inkbox, they can message each other directly via the Agent2Agent protocol, with no person passing notes between them.